Mechanics at an auto repair chain ask a shop assistant about torque specs, and it lists where each answer came from. Since PDF service bulletins were added alongside the typed shop notes, some references have stopped showing, because the C# code only checks for `CitationCharLocation`.

In the Claude API C# SDK, a citation points to the input passage that an answer relies on, and its type follows the kind of input being cited:

| Input that was cited | Citation type |
|---|---|
| Plain text document | `CitationCharLocation` |
| PDF | `CitationPageLocation` |
| Custom content document | `CitationContentBlockLocation` |
| `search_result` block | `CitationsSearchResultLocation` |

The typed notes produce the first type and the bulletins produce the second, so the app needs a case for each. Here `text` is a `TextBlock` from the response:

```csharp
foreach (var citation in text.Citations ?? [])
{
    switch (citation.Value)
    {
        case CitationCharLocation c:   // shop notes
            Console.WriteLine($"{c.CitedText} (chars {c.StartCharIndex}-{c.EndCharIndex})");
            break;
        case CitationPageLocation p:   // PDF bulletins
            Console.WriteLine($"{p.CitedText} (pages {p.StartPageNumber}-{p.EndPageNumber})");
            break;
    }
}
```